Only cloud sessions pass through a provisioning state in the Claude Compliance API; sessions on users' machines never do. That difference decides whether patience can fix a failed read. For a remote session whose status is `pending`, the 404 lasts until the session starts, after which `Remote session not found.` stops appearing for that reason. A local session has no equivalent stage, which is why `Local session not found.` is never a transient response.